Ingrid leads a small research engineering group and is reviewing a colleague's handover notes, which say the team's bucket passed Anthropic's check. She wants to know how old that result is before repeating it in her own status update.

The Anthropic Terraform provider records the time in `last_checked_at`, a read-only string on the `anthropic_beta_external_storage` resource, which represents a bucket in the organization's own cloud account. It gives when the bucket's latest recorded check ran, formatted in RFC 3339. The attribute is present in three of the status blocks: `status.active.last_checked_at`, `status.available.last_checked_at` and `status.draining.last_checked_at`.

The timestamp matters because the `healthy` boolean beside it reflects that same latest recorded check and can stay `true` after the bucket stops working. Ingrid can report the result together with its time, without treating it as monitoring.